**Q: We've put off evaluating our Claude prompt because we don't have hundreds of labeled examples. Is anything smaller worthless?**

Far from it. Teams often assume that volume means hundreds of cases, but Claude Academy's Introduction to Evals course says a set of 20 to 50 simple ones is a great start. A case is one input together with its expected answer.

The course's own example, built for a fictional engineering consultancy named Meridian, uses 50 cases: 30 typical project reports, 10 reports that cover several projects, and 10 reports with no risk section. Meridian includes the two unusual kinds because both reach it often enough that it wants them covered. Whatever size you choose, the mix should look like what production sends you.